A command-line tool that explains build failures sends a log to Claude and prints the answer. Its author writes plain, top-to-bottom Java with no callbacks, and he wants to handle the reply piece by piece as it comes in.

Synchronous streaming in the Anthropic Java SDK suits that style. On a synchronous client, which is the SDK's default, `createStreaming` returns a `StreamResponse` from `com.anthropic.core.http`. Open it in a try-with-resources statement, call `stream()`, and process each `RawMessageStreamEvent` chunk as it arrives. Here `client` is an `AnthropicClient` and `params` is a `MessageCreateParams` request:

```java
import com.anthropic.core.http.StreamResponse;
import com.anthropic.models.messages.RawMessageStreamEvent;

try (StreamResponse<RawMessageStreamEvent> streamResponse = client.messages().createStreaming(params)) {
    streamResponse.stream().forEach(chunk -> {
        IO.println(chunk);
    });
    IO.println("No more chunks!");
}
```

The line after `forEach` prints the closing message once the chunks have been processed. On a JDK earlier than 25, replace `IO.println(...)` with `System.out.println(...)`.